An engineering director submits a software bill of materials with several dozen packages and finds the package-by-package memo hard to take in at once. He would like an overview.

The oss-review skill in the ip-legal plugin of Anthropic's claude-for-legal repository tells Claude to offer a dashboard when a scan surfaces more than about 10 packages, or any time the user asks. His scan is well past that threshold, so the offer comes without a request.

The skill points to the plugin's CLAUDE.md under `## Outputs → Dashboard offer for data-heavy outputs` and asks Claude to shape the offer to a license review. The dashboard would show counts by license family (permissive, weak copyleft, strong copyleft, AGPL, proprietary, unknown), the risk distribution, and a table of findings with severity and package version.